Before restricting models company-wide, an operations manager at a software firm lists every Claude product his staff use. He wants to know where his restrictions will hold and where they won't.

On the Claude Enterprise plan, model access settings control which models and effort levels (computation per response) members can select. They are enforced in these products:

- Chat (web, desktop, mobile)
- Claude Cowork
- Claude Code (terminal, cloud sessions, desktop), with CLI version 2.1.199 or later
- Claude for Microsoft 365
- Claude Tag
- Claude Design

Two products are not yet supported: Claude in Chrome and Claude Security. His sales staff working in Microsoft 365 and his designers in Claude Design are covered by what he sets in Organization settings > Models. He shouldn't count on the same limits for colleagues using Claude in Chrome or Claude Security.